**Here's my plan, tell me if it's clever: I give contractors an admin key for Claude Tag with both read scopes stripped off. They can't see our Bundles' plugins, so handing it out is low risk?**

Stripping the read scopes doesn't make that key safe to spread around. If the Enterprise Admin API key has `write:claude_tag`, its holder can add a plugin to a Claude Tag Bundle without `read:claude_tag` or `read:plugins`. Those two scopes cover reading a Bundle's plugins and finding your organization's plugin IDs; neither is required for the write.

A Bundle gives Claude tools in Slack, and an added plugin's hooks and MCP servers run in the sessions using it. Restrict who holds any key with the write scope. The Claude Tag API is in beta, for Claude Enterprise organizations only.